Hours and prices for a make-to-order job belong to the `quote-build` skill, and they come only once the bid has been confirmed. A person who asks for either figure while a request for quote is still being read should therefore get a pointer to that later step, not an estimate. That boundary is written into `customer-inquiry-intake`, the RFQ-reading skill of Anthropic's Claude for Manufacturing plugin, which tells Claude of hours or a price at intake: "Do not estimate them here."